**Q: I run a small real estate team and we don't use BoldTrail yet. I figured I could add the BoldTrail plugin to Claude and try it without signing up for anything. Is that right?**

No, a BoldTrail account is required. You sign in to the BoldTrail plugin for Claude with that account, and the plugin works on the contacts, offices and records associated with your account and role. The plugin's Claude marketplace listing names its audience as real estate agents, team leads and brokers who use BoldTrail. As a team lead you fit that description by job, but your team would need to be using BoldTrail, and you would need an account to sign in with.